Clio is a system that Anthropic uses for aggregated, privacy-preserving data analysis. Aggregated analysis means that data is examined in combined form, as patterns across many users, so the results describe groups and not single people. With Clio, Anthropic can understand important trends and behaviors in how its products are used without compromising individual privacy or customer confidentiality. This description applies to research and aggregate usage analysis. A different, safety-focused version of Clio produces results that can be linked back to individual accounts.